**Self-test: true or false on Anthropic Python SDK release history**

Judge each statement about the Anthropic Python SDK, then read the explanation.

**1. Structured outputs used `output_config` from their first release.**
False. They entered the SDK as a beta in 0.73.0 (2025-11-14). The migration to sending the message format in `output_config` instead of `output_format` took place in 0.77.0 (2026-01-29), which also added Structured Outputs in the Messages API.

**2. Agent skills were supported before Claude Opus 4.5.**
True. Agent skills gained support in 0.71.0 (2025-10-16), while Claude Opus 4.5 was added in 0.75.0 (2025-11-24).

**3. Claude Sonnet 4.5 was added before `claude-opus-4-1-20250805`.**
False. Version 0.61.0 (2025-08-05) added `claude-opus-4-1-20250805`, and Claude Sonnet 4.5 followed in 0.69.0 (2025-09-29). Claude Opus 4.1 was marked as deprecated in 0.106.0 (2026-06-05).

**4. The MCP conversion helpers handle tools only.**
False. The helpers for the Model Context Protocol (MCP), introduced in 0.84.0 (2026-02-25), convert MCP tools, prompts, and resources.

**5. Search Result Content Blocks and Documents in tool results came in one release.**
False. Two months separated them: Search Result Content Blocks were supported from 0.57.0 (2025-07-03), and Documents in tool results from 0.66.0 (2025-09-03).

**6. A project on 0.72.0 has agent skills and Documents in tool results, but not structured outputs.**
True. Both of those features are older than 0.72.0, whereas the structured outputs beta appeared in the next feature release, 0.73.0. The same project also predates Claude Opus 4.5 support (0.75.0) and the MCP conversion helpers (0.84.0).